Kenji is defining data classes for an inventory assistant's admin tool. One button discards everything an agent has saved, and he needs to know what comes back from the Claude API so that he can model the reply.

The button calls the beta Delete a Memory Store endpoint, `DELETE /v1/memory_stores/{memory_store_id}`. Its return value is a `BetaManagedAgentsDeletedMemoryStore` object, which is a confirmation that a `memory_store` was deleted. The object has three fields:

- `type`, with the value `"memory_store_deleted"`
- `memory_store_id`, a string holding the deleted store's ID
- `id`, a string holding the same ID, which is deprecated in favor of `memory_store_id`

Kenji's class should rely on `type` and `memory_store_id`. None of the three fields carries the store's content, and by the time the confirmation arrives the store, its memories and its versions are no longer retrievable. The deletion can't be undone.